**Review: scope list for an IT automation key**

A teammate proposed the scopes below for an Enterprise Admin API key. Scopes are the permissions the key holds. The job must look up members and remove departed ones, download the current plugin files before uploading a new version, and read and then replace the organization's IP allowlist.

```
write:members
write:plugins
read:ip_allowlist
write:ip_allowlist
```

**Comment on `write:members`.** This Admin API user management scope handles the removal step. It also lets the key change member roles, create and withdraw invites, and sign members out everywhere (in beta). The lookup step is not covered, though. Listing and looking up members and invites, and reading roles with their permissions, come from `read:members`, so please add it.

**Comment on `write:plugins`.** The upload is covered. Be aware of everything else this Plugins API scope permits: choosing which version members are served, changing installation settings and deleting plugins, members' personal plugins included. Downloading plugin files belongs to `read:plugins`, which also reads plugins and their settings. The job needs that scope for its download step.

**Comment on the IP allowlist pair.** Here the read scope is redundant. `read:ip_allowlist` reads the organization's allowlist, but `write:ip_allowlist` reads it as well as replacing it. It is the exception among write scopes, which otherwise don't cover read endpoints. These Admin API endpoints are in beta.

**Suggested list:**

```
read:members
write:members
read:plugins
write:plugins
write:ip_allowlist
```